**Q: Writing a small token cache for Claude API federation. Is the expiry a timestamp? And how do I attach the token to requests?**

The expiry is a duration. In Claude Platform's Workload Identity Federation (WIF), `POST /v1/oauth/token` answers with a standard OAuth 2.0 token response as defined in RFC 6749 §5.1, and `expires_in` is an integer counting the seconds until the token expires.

Three string fields accompany it. `access_token` is the short-lived Anthropic token, recognizable by the prefix `sk-ant-oat01-...`. `token_type` is always `Bearer`. `scope` reports the OAuth scope that the matched federation rule granted.

Send the access token in the authorization header:

```
Authorization: Bearer <token>
```